**What a code intelligence plugin connects**

Each Claude Code code intelligence plugin links Claude Code to a language server for one language, using the Language Server Protocol (LSP). The plugin supplies two pieces of information: the command that starts the language server and the file extensions that the server handles. The server itself is a separate binary that you install on your machine. For example, the `gopls-lsp` plugin pairs with the `gopls` binary for Go.